**Q: Is a "user profile" something in my customer's Anthropic account that I have to look up?**

It sits on your side. In Claude Platform OAuth (beta), a user profile is a record in your own Claude organization, the organization account your company has with Anthropic, and it stands for one of your customers. When a customer links for billing, the resulting connection ties their Claude organization to one of these records.

Requests identify a profile with `user_profile_id`. At the pushed authorization request and token endpoints, a `user_profile_id` that isn't an active user profile in your organization is rejected with `invalid_request`. User profile requests go to the Claude API at `https://api.anthropic.com`.